VS Code and Cursor each have a direct install link for the Claude Code extension. People using some other editor built on VS Code can get it from a third-party marketplace, one that Anthropic does not endorse, maintain, or audit. That marketplace is Open VSX, and the extension's address there is https://open-vsx.org/extension/Anthropic/claude-code.